`anthropic.Anthropic()` called without arguments in the Python SDK picks up file-based SPIFFE credentials from the environment. `ANTHROPIC_IDENTITY_TOKEN_FILE` points at the JWT-SVID identity token that the spiffe-helper sidecar writes, such as `/var/run/secrets/anthropic.com/token`. Four more variables complete the Workload Identity Federation setup: `ANTHROPIC_FEDERATION_RULE_ID`, `ANTHROPIC_ORGANIZATION_ID`, `ANTHROPIC_SERVICE_ACCOUNT_ID`, and `ANTHROPIC_WORKSPACE_ID`.

```python
import anthropic

client = anthropic.Anthropic()

message = client.messages.create(
    model="claude-opus-5-6",
    max_tokens=1024,
    messages=[{"role": "user", "content": "Hello, Claude"}],
)
print(next(block.text for block in message.content if block.type == "text"))
```